**Questions a Portfolio Manager Might Ask About Claude for Financial Services**

**What exactly is it?**
Claude for Financial Services is a comprehensive solution that includes Claude Enterprise with capabilities specialized for financial analysis. Through one unified interface, financial professionals get direct access to the essential data sources behind market analysis, research and investment decisions.

**Can it help me keep track of several portfolios?**
Yes. Portfolio management is one of its common use cases. The product monitors positions across portfolios and tracks how they perform against benchmarks.

**Will it tell me which positions to buy or sell?**
That is not its purpose. Claude for Financial Services is built for research and analysis, not investment advice. Monitoring positions and tracking performance are analytical tasks, while a recommendation to trade would be advice.

**Who helps us connect our data?**
Customers receive a dedicated implementation team, which assists in connecting the data sources most relevant to the customer's workflows. Connecting a provider requires a valid license for that provider.

**Will my analysts be shown how to use the integrations?**
The implementation team also provides training on maximizing the value of the integrations it helps set up.

**How do I find out what it costs?**
Pricing and implementation details are available in two places. You can contact Anthropic's Sales team, or you can visit the AWS Marketplace.

**Where do I send questions that are not about price?**
Questions about Claude for Financial Services go to the Sales team.